**Q: How does Datadog Agent Observability help before an agent ships?**

It supports testing through structured experiments and evaluation datasets. An evaluation dataset is a set of cases used to judge how well an agent performs, and in Datadog Agent Observability these datasets are generated from production traces, the recorded steps of real workflows. Teams use the experiments and datasets to build, validate and benchmark three things: prompts, models and configurations. Datadog, in its Claude Marketplace listing, presents this capability as a way to "Ship reliable AI agents faster."